A schema that stores Microsoft Purview sensitivity labels from the Compliance API (beta, Claude Enterprise) should allow nearly every field to be `null` or missing. Take this sample item from the `purview_sensitivity_labels.labels` array:

```json
{"label_id": "1e5447a7-0548-4856-b1af-4c253c3ad016", "entra_tenant_id": "f44a5b26-9898-45b5-9cf1-e62a1a758d3c", "set_at": "2026-09-30T14:02:11Z", "has_protection": false}
```

Another item might arrive without `has_protection`, `set_at`, or `entra_tenant_id`. The one value present on every item is the GUID that identifies the label, `label_id`.